# Code review: blocking an upload host in a Claude Tag Bundle

**Change under review.** The author wants Claude to stop reaching `uploads.example.com` anywhere in a workspace. This Python script adds a block entry, a domain entry that refuses Claude's requests to a host, to the Claude Tag Bundle attached to the workspace:

```python
client = anthropic.Anthropic()

domain = client.beta.organization.claude_tag.bundles.domains.create(
    "capp_011CZkZjLP1cWxj5EtMmdgbq",
    match={"hosts": ["uploads.example.com"]},
    action={"type": "block"},
)

print(domain.id)
```

**The call is correct.** With only `hosts` in `match`, a block entry applies to every port, method, and path. Please keep it that way. An earlier draft narrowed the block to one path, and blocking part of a host is less dependable and can break some tools.

**"Anywhere in the workspace" isn't established yet.** The order of precedence ranks a channel's Bundles above its workspace's. A block entry wins over other matches at the same level, but a channel's Bundle can allow a host that the workspace's Bundle blocks. Check every Bundle before calling the host blocked.

**The description overstates coverage.** A block entry doesn't stop every way of reaching a host. Opening a page with Claude's fetch tool is one route it misses. Review the requests that domain entries don't cover and reword the claim.

**Running it.** The Claude Tag API is a beta, identified by the header `experimental-claude-tag-2026-10-21`, and only Claude Enterprise organizations can use it. Beyond the API's general prerequisites, the Enterprise Admin API key in `ANTHROPIC_API_KEY` needs `write:claude_tag` for this change and `read:claude_tag` for the Bundle check. Confirm that the `capp_` ID is the right Bundle and that it's attached wherever the block should apply.